`ant auth login` lets you create a Claude SDK client with an empty constructor afterwards.

```
ant auth login
```

This command and setting `ANTHROPIC_API_KEY` are the two standard fixes for a 401 `authentication_error` from the Claude API. Raw HTTP calls have an extra rule when they use an OAuth token: send it as `Authorization: Bearer <token>`, because putting it in `x-api-key` causes a 401.